**Vulnerability classes covered by the end-of-turn review**

The end-of-turn review in Claude Code's security-guidance plugin is a model review of the git diff produced during one round of Claude working and replying. Because a separate Claude call reads the change, it catches issues that a string match cannot. Examples are authorization bypass, insecure direct object references, injection, server-side request forgery, and weak cryptography. It complements the plugin's per-edit check, which matches risky patterns such as `eval(` without a model call. The review needs a git repository and can still miss issues.